An engineer building an internal writing assistant wants a settings dropdown where colleagues pick which Claude model answers them. The company reaches Claude through its AWS account using Claude Platform on AWS, the Anthropic-operated service with AWS authentication and billing, so the dropdown should hold only IDs offered there.

The available models are:

- **Claude Fable:** `claude-fable-5-2`, `claude-fable-5-1`, `claude-fable-5`
- **Claude Opus:** `claude-opus-5-6`, `claude-opus-5-5`, `claude-opus-5`, `claude-opus-4-8`, `claude-opus-4-7`, `claude-opus-4-6`, `claude-opus-4-5`
- **Claude Sonnet:** `claude-sonnet-5-6`, `claude-sonnet-5-5`, `claude-sonnet-5`, `claude-sonnet-4-6`
- **Claude Haiku:** `claude-haiku-5-5`, `claude-haiku-4-5`

Claude Opus 4.5 (`claude-opus-4-5`) is deprecated, so the engineer labels it that way in the menu. Each selected value can go straight into the request's `model` field, because these IDs match the first-party Claude API exactly and need no prefix.